While drafting an agent that tracks speech-recognition research for a call-center product, a developer types a bare model name on one line and then stalls. She also wants to say how much effort the model should spend, and she cannot see where that setting belongs.

The Field monitor quickstart, a Claude Managed Agents template that scans software blogs and writes a weekly brief, is a working reference. In the YAML frontmatter of its `agent.md`, `model` is an object with two nested keys, one for the model identifier and one for the effort level:

```yaml
model:
  id: claude-opus-5-6
  effort: low
```

So `effort` is indented under `model`, next to `id`. The template's own choices are `claude-opus-5-6` for the model and `low` for effort, and she can copy that block into her agent's frontmatter as written.